**Q: Did Anthropic do anything with usage limits when Claude Cowork came to mobile and web?**

Yes. To mark the launch on July 7, 2026, Anthropic extended its doubled Claude Cowork usage limits through August 5. The company said that the extension left plenty of room to try bigger tasks. Cowork is the product in which a user hands Claude a job and Claude works across files, calendar, email, the web and other connected tools until it is finished. The offer was tied to that launch of the mobile and web versions, and August 5 was the date given for how long it ran.